**Q: I've just joined a project and I barely know my way around the repo. A teammate said the Explanatory Output Style plugin would teach me things while Claude does my tasks, but that it uses more tokens. Did she get that right?**

She is right on both counts. When the Explanatory Output Style plugin from the Claude marketplace is enabled, Claude provides 2-3 key educational points about your codebase as it writes code, so you learn about the project while your tasks get completed. The cost is the one she described: the plugin increases token usage, because the instructional material is extra output on top of Claude's normal response.